**Q: I heard Legal Soft built its own Claude interviewing tool and had to screen fewer candidates after cutting staff. True?**

Neither part is right, going by Anthropic's November 3, 2025 article "Building AI agents for startups." Legal Soft used Micro1's technical interview platform, which is powered by Claude. With it, the company shrank its interviewing team from 33 to 12 staff members and still maintained 10,000 candidate screenings a month. Anthropic reported that the change saved Legal Soft over $400,000 annually in recruitment costs and improved its EBITDA margins by 30%.